The "Disable" button on the "Ask Your Org" project turns off Claude enterprise search for a Team or Enterprise organization. If the organization has already set the project up and decides to stop using it, an Owner must do this manually: locate "Ask Your Org", then click "Disable". The change applies organization-wide, and it is what removes the project from users' accounts.